**Q: After the ai-governance-legal cold-start interview, which part of the summary deserves the closest read?**

The use case registry. In the anthropics/claude-for-legal repository, the plugin's cold-start-interview skill has Claude show a closing summary and say: "Here's what I heard. The use case registry is the part to check hardest — did I capture your red lines correctly? Those drive the triage skill." Red lines are the AI uses that get an automatic no regardless of framing. The skill asks you to confirm them because triage, run with `/ai-governance-legal:use-case-triage`, depends on them when it evaluates a proposed AI use case.